**Cleaning up worktrees in Claude Code without losing unpushed commits**

Unpushed commits were protected from deletion in agent view by Claude Code 2.1.208 (July 14, 2026). In that release a session row stayed in place whenever its worktree was kept, renamed-branch worktrees could be deleted, and a worktree name used again reset to the current base. The agent view shortcut whose deletion behavior changed was Ctrl+X.